**`last_modified`, `created_at` and `file_size` on `SDKSessionInfo`**

`last_modified`, `created_at` and `file_size` are the numeric properties of `SDKSessionInfo`, the session metadata type in the Python Agent SDK. `last_modified` (`int`) gives the time the session was last modified, and `created_at` (`int | None`) gives the time it was created. Both count milliseconds since epoch. `file_size` (`int | None`) reports the size of the session file in bytes and is `None` for remote storage backends.

```python
from claude_agent_sdk import list_sessions

for session in list_sessions(limit=5):
    print(session.created_at, session.last_modified, session.file_size)
```